**First week with Go, so be gentle. My Claude call gave me a non-nil `err`. How do I work out what kind of failure it is?**

Start with `errors.As`. Anthropic's Go SDK has a single error type, `*anthropic.Error`, with no separate types per status. Every error response from the Claude API fills it, and you then compare its fields.

```go
var apierr *anthropic.Error
if errors.As(err, &apierr) {
	if apierr.StatusCode == http.StatusTooManyRequests {
		// 429
	}
	// any other error response
} else if err != nil {
	// not an error response
}
```

The `else if` branch receives any other `err` that isn't `nil`. That covers three situations: the connection failed, the client timed out, or the connection dropped in mid-stream.